Three kinds of value are available under **Linked account** when you create a Developer API key for the Claude API in the Claude Console, and the choice sets who the key acts as:

- Your own name, marked **(you)**, produces a personal key.
- A service account produces a service account key. Only organization admins can select one.
- **Not linked** produces a legacy workspace key, which should not be used for new integrations.